**Partway through a long setup job, our Claude agent needs to show the operator a shell command to copy and run. My plan was to read it off the status notes. Good idea?**

Use a different channel for that. Progress updates (beta, on the Messages API with `thinking.display` set to `"updates"` and the `thinking-display-updates-2026-08-18` beta) are short status notes about what Claude found and what comes next. The text that you receive is a summary of Claude's note, and Claude can skip an update.

When people need exact text in the middle of a task, such as code or your shell command, give Claude a custom tool that sends a message. Claude calls the tool with the text, and your app delivers it to the operator. Progress updates can still run alongside as the status line.